Volunteer materials fit an organization's needs and brand when Claude knows the organization. That means telling Claude its name, mission and programs, what each volunteer role does, how many volunteers there are and whom they serve, which training and background check policies apply, and which background check providers are in use. Communication preferences, culture and, if available, logos, branding or style guides help as well. Existing files can serve as context: in Claude Academy's volunteer management example, the user provides two PDFs, an organizational overview and a volunteer handbook containing role descriptions.